Kwame's app lets operators switch how much the agent may do without asking. One day someone mistyped the mode name in a config file, nothing complained, and the mistake went unnoticed. He now wants bad values caught immediately.

Upgrading the Claude Agent SDK for TypeScript solves this. In version 0.3.214, `set_permission_mode` began rejecting unrecognized permission modes with an error; before that it silently adopted them. The same release made the `'manual'` alias accepted at every ingress, that is, everywhere a mode can be passed in. `'manual'` had been added in version 0.3.200 as an alias for the `'default'` permission mode in SDK inputs. On 0.3.214 or later, Kwame's app should catch the error from a failed mode change and show it to the operator, while config files that say `'manual'` are accepted.